# Decision Guide: Is a Playbook Detailed Enough for Cap Review?

Teams using the commercial-legal plugin from Anthropic's claude-for-legal GitHub repository record their negotiating positions, or playbook, in a practice profile. The plugin's vendor-agreement-review skill ranks the cap amount as the least important part of a liability cap and has Claude report four dimensions rather than one line item: direct versus indirect/consequential damages, cap base, cap-carveout interaction, and the playbook position per dimension. Three questions show whether a profile supports that review.

**Does the profile hold four cap positions?** The skill says it should:

- The direct cap is stated as a multiple of fees.
- Indirect damages are marked excluded, capped or uncapped.
- The carveout list says what is acceptable above the cap.
- The cap base names the definition that the team will accept.

If there is just one "standard position" field, the skill tells Claude to suggest splitting it into direct, indirect, carveouts and base.

**Is the base defined?** A "12-month cap" might refer to total fees ever paid, fees under the current order form, fees over the last 12 months of usage, fees payable in the current 12-month period, or fees paid in the 12 months preceding the claim. The gap between them can reach an order of magnitude. Claude quotes the contract's exact language and, where it is unclear, uses this flag:

```
Cap base is ambiguous — `[the quoted language]` — could mean [X] or [Y]. Confirm before signing.
```

**Does the preferred position hold under this contract's law?** A playbook carries one governing-law preference everywhere, but enforceability varies materially. The skill's jurisdiction delta check compares the actual governing law with the top divergences. On a conflict, Claude flags the position as unenforceable, restricted or subject to statutory override, tagged `[jurisdiction — verify]`.